# Worked example: one test loop against a Claude Code self-hosted environment

A platform team has rebuilt the runner image for its Claude Code self-hosted environment (public beta on Team and Enterprise plans). Before promoting the image, CI runs a full session on a test environment to confirm that the image, git access, and the team's custom tools work. The runner shares a host with the script and has a capture Stop hook that saves each turn's final reply under the directory `E2E_REPLY_DIR`. The script's machine runs Claude Code v2.1.224 or later.

**Step 1: create the session.** From a git checkout, which lets the CLI detect the repository through the `origin` remote, the script runs:

```bash
claude -p "<prompt>" --environment <environment-id> --output-format json
```

Adding `--ref <branch>` would base the session's checkout on that ref. The command returns without waiting for Claude and prints a single line:

```json
{"ok":true,"session_id":"session_...","title":"...","url":"...","pool_id":"..."}
```

Had creation failed, the line would be `{"ok":false,"error":"..."}` with exit status 1. Certain earlier errors, such as a missing prompt or cloud sessions being unavailable for the organization, also exit 1 but print to stderr and produce no JSON.

**Step 2: read the first reply.** Using `session_id` from the output, the script waits for the reply in `$E2E_REPLY_DIR/<session_id>.txt`, which the hook fills once the turn completes.

**Step 3: send a follow-up.**

```bash
claude -p "<message>" --cloud <session_id> --output-format json
```

This posts a user event to the existing session and exits.

**Step 4: read the second reply.** The script waits on the same file again. The hook appends, so the follow-up's reply arrives after the first one.